A UX designer and a product lawyer are arguing over a sign-up screen. The designer asks whether a merely confusing consent step is something regulators care about, or only a matter of taste.

The privacy-legal plugin in Anthropic's claude-for-legal repository speaks to this in its Privacy Currency Watch file, `references/currency-watch.md`, last verified on 2026-05-10. The file lists dark patterns as an FTC enforcement trend and describes the FTC's "pattern of treating confusing consent flows as deceptive." By that account the regulator has cared about such screens. The file does not present the position as settled: it advises verifying the FTC's current enforcement posture, since enforcement trends are among the areas most likely to have moved since model training. The lawyer should make that check before advising on the screen.